The list that the Claude Tag API gives as the source of `instructions` names every level that contributes guidance text, broadest first. It marks no boundaries, so it can't show where one level's text ends. The list is empty when no level contributes, and in a read of stored values the only name it can hold is the channel or workspace itself. One level's own text comes from reading that level's stored values. The organization's Slack defaults are the exception, and their text is found in claude.ai. This API is a beta for Claude Enterprise organizations only.